A podcast-transcript search tool resends the same long episode text with every listener question. Its owner asks whether having the API remember that text costs extra, and whether marking more places to remember raises the bill.

Prompt caching on the Claude API charges by content. Relative to a model's base input token price:

- Writes to the 5-minute cache cost 25 percent more.
- Writes to the 1-hour cache cost 2x.
- Reads cost a fraction of the base price, with a multiplier that differs by model, so no single figure covers every model.
- Uncached content is billed as regular input.

The `cache_control` markers, called cache breakpoints, are free. Using one or four makes no pricing difference in itself, because only the amount of content cached and read matters. The transcript is charged at the write rate when stored and at the model's read rate on each hit.